**Q: If I already ran brand discovery in the Brand Voice plugin, the report becomes the main input for the guidelines, right?**

That's right. When a discovery report is provided, the guideline-generation skill in Tribe AI's Brand Voice plugin for Claude Cowork tells Claude to treat it as the primary input. A discovery report is what the plugin's discover-brand skill produces, and it takes priority because the sources in it have already been triaged and ranked. Claude is instructed to extract the report's pre-triaged sources, its conflicts and its gaps, and to use the ranked sources directly. Primary does not mean exclusive: the skill also says to supplement the report with additional analysis as needed.